A freelance photographer on the Pro plan is spending a week shooting in a village where he doesn't speak the language. He plans long translated conversations with residents during the day and wants to use Claude for captions and client emails each evening. He wonders whether the spoken sessions come out of a separate allowance.

They don't. Live translation, the feature in which two people share one phone while Claude shows and speaks each translation, counts toward a user's regular usage limits. The photographer's daytime conversations therefore draw on the same limits as his evening writing, so he should plan for both together.

Live translation is in beta on Pro, Max, and Ultra plans. It is available in Claude for iOS, on iPhone only, and in Claude for Android.